**A user pasted a password into the chat and it has to be deleted. Won't editing that message break Claude's thinking?**

It will, and you should delete it anyway, because safety and privacy rank above keeping thinking valid. That applies on Claude models with preserved thinking, such as Claude Sonnet 5.6, where changing an earlier message normally invalidates the thinking after it.

Take the secret or personal data out of the message where it appeared, then out of every other message and summary that repeats it. A compaction block (the summary that the Claude API writes) might hold the text too. In that case, delete the whole block and start from a summary you write yourself. Finish by deleting each `thinking` and `redacted_thinking` block that comes after the text's first appearance.